Work should be finished and tested before a single Claude Code command turns it into a pull request, and the description that Claude generates should be read afterward and edited where necessary. That advice comes from the best practices in the README of Anthropic's Commit Commands Plugin. It applies to `/commit-push-pr`, which the README reserves for the moment a developer is ready to open the pull request.